Every order in a print shop's workflow needs three steps in sequence: fetch the job, fetch the paper stock, reserve the press. The developer planning this agent on the Messages API believes that Claude can make only one tool call unless it reasons between steps, and has begun scripting the sequence by hand as a fallback.

That belief mixes up two things. Interleaved thinking, which is thinking between tool calls, changes where thinking appears in Claude's turn. It is not a requirement for multi-step tool use, because Claude can chain tool calls with or without it. Without it, Claude thinks once at the start of the turn and can still run all three steps. With it, a model such as Claude Opus 5.6 can also pause to reason after a result, which helps when the paper stock lookup should change which press gets reserved.